A team lead tallies what each agent run costs, but his script skips failed runs on the assumption that they report nothing. The monthly totals come out low.

Every result subtype in the Claude Agent SDK, including the error ones, carries `total_cost_usd`, `usage`, `num_turns` and `session_id`. He can record cost from failed runs and resume them.

Two cases need guards. A session crash can end with no result at all, or with an `error_during_execution` result whose cost fields may be zeroed and whose `stop_reason` is `null`. And in Python, `total_cost_usd`, `usage` and `model_usage` are typed as optional, so he must check for `None` first. For a `ResultMessage` named `message`:

```python
if message.total_cost_usd is not None:
    print(message.total_cost_usd)
```